While building a recipe app's bulk job to tag dishes by cuisine, a developer copies a teammate's snippet without its header lines. Python stops with a `NameError`, and guessing where the two missing classes live hasn't worked.

Those classes are the Anthropic Python SDK's types for the Message Batches API, which processes Messages API requests asynchronously at half price. They come from two different modules:

```python
from anthropic.types.message_create_params import MessageCreateParamsNonStreaming
from anthropic.types.messages.batch_create_params import Request

item = Request(
    custom_id="request-1",
    params=MessageCreateParamsNonStreaming(
        model="claude-opus-5-6",
        max_tokens=16000,
        messages=[{"role": "user", "content": "Name the cuisine of pad see ew"}]
    )
)
```

`MessageCreateParamsNonStreaming` holds the Messages parameters for one call and is imported from `anthropic.types.message_create_params`. `Request` wraps those parameters with a `custom_id` and is imported from `anthropic.types.messages.batch_create_params`. A list of `Request` items is passed to `client.messages.batches.create(requests=[...])`.